**Which plugin versions can be rolled back to or promoted**

Three conditions limit a rollback or promotion in a Claude Enterprise organization. The plugin has to be organization-owned, because a member's own plugin is refused with `403`. The chosen ID has to belong to that plugin's versions, or the answer is `404`. With content scanning turned on, the build also has to be servable to members, and one that is not produces `409 scan_pending` or `400 scan_failed`. These checks apply to the `served_version_id` sent to the Plugins API endpoint `POST /v1/organizations/plugins/{plugin_id}`.